# Worked example: debugging an upload from Claude Code to `save_to_folder`

A developer has a remote MCP server, listed in the Connectors Directory, with a tool named `save_to_folder`. It receives files through Claude's file transfers, which use the experimental MCP extension `io.modelcontextprotocol/files`. An upload has three parts: a first call that the server answers with an upload request, the file sent to a target (a storage URL), and a second call that runs the tool.

She starts Claude Code in the folder that holds `Q3 report.pdf`, asks Claude to send it to the tool, and approves the tool call and the transfer when asked.

**Attempt 1.** The result includes "has not approved this connector's current address". She had changed a server URL on her listing after Anthropic approved her hosts, so she requests approval again.

**Attempt 2.** Her server receives no call. That symptom has two checks: the server's address against the listing, and the tool's schema against the file argument format. The schema is wrong, and she corrects it.

**Attempt 3.** The first call arrives, but storage sees nothing. She checks the target URL's host against the requirements and her response against the upload request format, and finds a mistake in the response. An `include` target would also need checking against its own rules.

**Attempt 4.** Storage receives the file, yet no second call follows. The suspects are a redirect, a late response, or a response sent before the whole file arrived. Her storage was redirecting.

**Attempt 5.** The PDF is in her product, which confirms the upload. A download test is confirmed when storage has served a `GET` for the file.